An organization whose managed settings require the sandbox may still want Claude to use its iOS Simulator tools in Claude Desktop. From Claude Desktop v5.1231.0 onward, a managed key keeps those tools turned on in that situation, and it belongs in each place where the sandbox is required. That key is `allowMobileSimulatorToolsOutsideSandbox`, which takes the JSON boolean `true`:

```json
{ "allowMobileSimulatorToolsOutsideSandbox": true }
```